# Five misconceptions about preserved thinking on the Claude API

Replayed `thinking` blocks pass the prefix check only when the conversation before them is unchanged. The setting `thinking.block_binding.prefix_mismatch_behavior` (`"error"` or `"drop_block"`) governs failures.

**"With `drop_block` on, the problem is solved."** Requests succeed, but the history edit is still there. Claude can use more output tokens to work out reasoning that it can no longer read, and that recurs each turn if the change does. The prompt cache is lost from the first dropped block onward, and quality and latency can be affected.

**"So `drop_block` is always wrong."** It has proper uses: measurement, a recorded stopgap during a fix, and a planned drop such as one after your own summary. The misuse is leaving it on to mask a change that your code repeats. Evaluate it on your own workload before depending on it.

**"Client-side compaction must be rewritten."** It need not be. Keep-tail and background compaction cannot be made append-only on the client without the `compact-2026-09-04` beta (on-demand compaction). If your code summarizes or cuts older turns, either remove the thinking from the turns you keep or send `"drop_block"`.

**"A system message means the same wherever it sits."** Lifting a mid-conversation `role: "system"` message into the top-level `system` field invalidates all thinking blocks in the conversation. Libraries, proxies and gateways should leave it in place.

**"To stop tool calls, omit the tools."** Keep the `tools` array and send `tool_choice: {"type": "none"}`, because `tool_choice` is outside the compared prefix.